**Q: My users write things like "divided by" instead of typing symbols. I assumed I'd need to parse that into math myself before Claude can use my calculator tool. Do I?**

The Claude Cookbook recipe "Using a calculator tool with Claude" (April 3, 2024; Python SDK, model set to `claude-opus-4-1`) did no such parsing. It sent "What is 15910385 divided by 193053?" unchanged, and Claude produced the tool input `{'expression': '15910385 / 193053'}`, replacing the words with the `/` operator. That input fit the tool's `input_schema`, which defines one required string parameter:

```python
"input_schema": {
    "type": "object",
    "properties": {
        "expression": {
            "type": "string",
            "description": "The mathematical expression to evaluate (e.g., '2 + 3 * 4').",
        }
    },
    "required": ["expression"],
},
```